**Interrupted the session, and the agent update still fails**

You interrupt a Claude Managed Agents session (beta), try to update its `agent`, and get a 400. The cause is a dynamic workflow run that remains open: interrupts stop the agent's turn but end no run, and the update is refused whether the run is working or paused. Have the agent stop its runs, or hold off until `workflow_run.status_ended` has arrived for all of them. A paused run might stay open if left alone. Until the runs end, `sessions.update()` keeps failing with `workflow_run_open`.